A bakery chain's parent company has acquired three regional brands, each with a Claude organization linked to the parent. Its developer tried to fetch security results for all three by joining their IDs with commas in one URL.

The Security posture endpoint of the Claude Compliance API reads one organization per call, so three organizations take three calls. One credential can serve them all: a Compliance Access Key for the parent organization can name any linked organization. A key issued for a single organization can name only that organization. The key needs `read:compliance_org_data` or `read:org_audit`.

This shell loop assumes that `ORG_IDS` holds space-separated `uuid` values from List organizations:

```bash
for org in $ORG_IDS; do
  curl --fail-with-body -sS \
    "https://api.anthropic.com/v1/compliance/organizations/$org/security_posture" \
    -H "x-api-key: $ANTHROPIC_COMPLIANCE_ACCESS_KEY" \
    -H "anthropic-version: 2026-10-21"
done
```